An architecture firm has an agent that checks floor-plan exports for mislabeled rooms. The firm's developer uses self-hosted Claude Managed Agents and starts the sandbox himself as a worker on an office server. He wonders how the exports should reach the agent and where the findings will turn up.

When the sandbox is a worker that you start, you handle the files directly through the working directory, the folder where the agent keeps its files. Put the files there before you send the message, then read files from that same directory afterward. No API serves the working directory.

Order is the detail to get right. His script should first copy the floor-plan exports into the worker's working directory, next send the message asking for the check, and finally open that directory to pick up the report the agent wrote.